# Basic and extended veloVI calls compared

The veloVI reference in the scvi-tools skill of Anthropic's bio-research plugin uses two calls in both a basic and an extended form. veloVI is a deep learning model of RNA velocity, the estimate of a cell's future state from spliced and unspliced RNA. The basic forms appear in the pipeline function `run_velocity_analysis`.

| Call | Basic form | Extended form | What the extension adds |
|---|---|---|---|
| `scvi.model.VELOVI.setup_anndata` | spliced and unspliced layer names | also `batch_key="batch"` | batch-aware velocity for multi-batch data |
| `get_velocity` | `n_samples=25` | `n_samples=100, return_mean=True, return_numpy=True` | uncertainty estimates |

**Setup.** With several batches, the call becomes `scvi.model.VELOVI.setup_anndata(adata, spliced_layer="spliced", unspliced_layer="unspliced", batch_key="batch")`. It is followed by `model = scvi.model.VELOVI(adata)` and `model.train()`.

**Velocity, basic.** Once training ends, the pipeline stores a single velocity result next to latent time (pseudotime from velocity) and builds the velocity graph. It adds neighbors and a UMAP through `sc.pp.neighbors` and `sc.tl.umap` only if `adata.obsm` lacks `X_umap`.

```python
adata.obs["latent_time"] = model.get_latent_time(n_samples=25)
adata.layers["velocity"] = model.get_velocity(n_samples=25)
scv.tl.velocity_graph(adata, vkey="velocity")
```

**Velocity, extended.** The uncertainty version, written for a trained model named `vae`, unpacks two results. The standard deviation goes into its own layer, its mean along `axis=1` gives a per-cell value, and that value colors a UMAP.

```python
velocity_mean, velocity_std = vae.get_velocity(
    n_samples=100,
    return_mean=True,
    return_numpy=True
)

adata.layers["velocity_uncertainty"] = velocity_std
adata.obs["mean_velocity_uncertainty"] = velocity_std.mean(axis=1)
sc.pl.umap(adata, color="mean_velocity_uncertainty")
```